Microsoft Entra ID single sign-on (SSO) setup for Claude calls for administrative roles on both sides of the connection. In Claude, the required role is Owner or Primary Owner on a Team or Enterprise plan, and Admin in a Console organization. In Entra, the required role is Global Administrator or Application Administrator. The Claude role and the Entra role are both prerequisites, so having only one of them is not enough.